A biostatistician has joined an outside committee that watches over participant safety in a phase 3 trial. He wants to know whether the study team will alert the committee quickly about every grave medical event or only those that seem linked to the treatment.

Either arrangement is possible. The FDA clinical protocol template in Anthropic's clinical-trial-protocol skill addresses this in Section 8.3.6 (Serious Adverse Event Reporting). Studies overseen by a Data and Safety Monitoring Board (DSMB) or another independent oversight body, such as a safety monitoring committee or independent safety monitor, may be required to submit expedited notification of all serious adverse events (SAEs), or only of SAEs thought to be related to the study intervention. The template does not pick one option for every trial. It asks writers to describe the SAE reporting procedures, including timeframes, so he looks there to learn which applies.